**Switching off a page that nobody opens**

An operations engineer at a weather-alert service has added a proxy rule to hide the web page on the agent server, since the team works entirely from code. The rule is one more thing to maintain, and he would like to remove it.

A self-hosted Claude Managed Agents server serves that page, the console, by default, and a setting turns it off. He adds `serve: false` to the `console` section of the settings file, creating the section if the file has none:

```yaml
console:
  serve: false
```

Then he restarts the servers. After the restart, the server stops serving the console. The alert pipeline is unaffected, because agents and sessions keep working through the API.